**Modern Web Guidance: what the plugin is and what it covers**

Modern Web Guidance is a plugin listed in the Claude marketplace for use with coding agents. It places up-to-date web platform expertise directly in the agent's context, so that the agent stays current with web best practices. According to its listing, the plugin is backed by the Google Chrome team.

The material falls into two collections. The first describes 102 modern web features, grouped under three headings: CSS & Layout, HTML & DOM, and JavaScript & APIs. The second is organized around developer tasks and holds 129 real-world developer use cases, which span accessibility, forms, performance and UI components.

This guidance points in a particular direction. The plugin steers the agent toward native browser APIs and modern standards, and away from legacy patterns and unnecessary dependencies.

Web features are not all treated the same way. The plugin's skill, the part that finds and supplies guides, separates them into two groups. Features marked "Baseline Widely available" need no fallbacks. Newer features require progressive enhancement. The skill provides nuanced fallback recommendations for each group, so the advice that an agent receives depends on which group a given feature belongs to.